# Briefing: what to know before patching the Anthropic SDK for PHP

**Subject.** The Anthropic SDK for PHP, developed in the GitHub repository anthropics/anthropic-sdk-php, lets PHP applications use the Claude API. This briefing covers four points from its CONTRIBUTING.md that affect a team planning to submit code.

**Hand-written patches sit on top of generated code.** The greater part of the SDK comes from a code generator. A manual patch is not lost when the code is generated again, since modifications persist between generations. It may, however, lead to merge conflicts with the changes that the generator brings in.

**The test suite has a prerequisite.** The command for running tests is `./scripts/test`, but most tests require a mock server set up against the OpenAPI spec. The guide points to Prism, from the stoplightio/prism repository, for that server. It is started by passing the path to the spec file:

```sh
$ npx prism mock path/to/your/openapi.yml
```

**Publishing depends on the route a change takes.** Packagist is where the SDK's package, `anthropic-ai/sdk`, is published. When changes are made via the automated release PR (pull request) pipeline, publication to Packagist should happen automatically. If they bypass the automated pipeline, a manual release may be needed.

**Contributions carry a license agreement.** The guide states: "By contributing to this repository, you agree that your contributions are licensed under the Apache License, Version 2.0". The `LICENSE` file in the repository holds the terms.